# Triage Queue: Three Tickets About `ant` Logins

All three tickets concern the OAuth profile, the saved login that `ant auth login` creates for Anthropic's `ant` CLI and the Claude API SDKs.

**Ticket 1: "Claude Code made me sign in again."** The reporter has Claude Code's Bash sandbox on, and `ant` runs inside it. A sandboxed call has no way to save a renewed token, and a fresh sign-in can be the result. *Resolution:* check the `expires` time in `ant auth status`. When it has passed, type `! ant models list` before other calls. The leading `!` runs that command outside the sandbox.

**Ticket 2: "`ant` works on Windows, but my PHP app reports a credential error."** The app uses a PHP SDK release earlier than 1.11.0, which on Windows reads a different folder from `ant`. *Resolution:* copy the `Config dir` shown by `ant auth status` into `ANTHROPIC_CONFIG_DIR`. A related mismatch occurs on Linux and macOS when `XDG_CONFIG_HOME` is set: `ant` uses `$XDG_CONFIG_HOME/anthropic`, while the Python, Java, Ruby and PHP SDKs read `~/.config/anthropic/`. It can appear as a 401, and the same fix applies.

**Ticket 3: "I want to clear my login on macOS. My shell points `ANTHROPIC_BASE_URL` at a gateway."** Plain logout is the wrong form here. From `ant` 2.9.0, logout revokes the tokens in addition to deleting them, using the profile's saved `base_url` or, failing that, `ANTHROPIC_BASE_URL`. The gateway could therefore get the tokens. *Resolution:*

```sh
env -u ANTHROPIC_BASE_URL ant auth logout
```

This deletes the active profile's tokens. Appending `--all` deletes every profile, so add it only if that is the intent.